**Q: We post a lot of video and want to know how we stack up against rival brands. Which social metrics in the marketing plugin's performance-report skill help with that?**

For video, the skill in Anthropic's knowledge-work-plugins repository offers two rates. Video view rate is views / impressions and tells you how well the video's hook works. Video completion rate is completed views / total views and tells you about video quality and whether the length fits. For the competitive picture, use social share of voice, which is your mentions / total category mentions and shows brand visibility versus competitors. The skill also defines follower growth rate as net new followers / total followers per period, a measure of audience building.